**Telling Claude the coordinate space before it zooms**

For Claude to request zooms in the right pixel coordinates, the prompt states each image's dimensions and the origin. The Claude Cookbook's Python zoom loop puts everything in one user message. The question comes first. Each image follows a text label with its width and height in pixels ("Image 0", "Image 1" when there are several), and this note comes last:

```python
"\nPixel coordinates start at (0, 0) in the top-left corner, with x increasing "
"to the right and y increasing downward. Use the zoom tool to examine small "
"details like legends, axis labels, and closely spaced values."
```

The images sent are base64 `image/png` blocks, pre-resized by the notebook's `prepare_image`.